**Broadcasting versus direct commands on Windows**

Reaching every participant and reaching a single participant use the same call in the Zoom plugin's Windows Video SDK C++ example, found in Anthropic's knowledge-work-plugins repository. For a broadcast, the code passes a null user. For a direct message, it passes the recipient's `IZoomVideoSDKUser*` pointer. Either way the text starts as a `std::wstring` named `command`, and the command channel method doing the work is `sendCommand`.

```cpp
// in SendToAll
ZoomVideoSDKErrors err = m_cmdChannel->sendCommand(nullptr, command.c_str());
```

```cpp
// in SendToUser
ZoomVideoSDKErrors err = m_cmdChannel->sendCommand(user, command.c_str());
```